**Q: I work in learning and development. I'd guess T. Rowe Price pairs its Claude rollout with efforts to prepare its staff for AI. True?**

True. T. Rowe Price's work with Claude fits into the firm's broader AI efforts, which include training, talent development, and responsible-use guidance. These efforts are meant to help the firm's associates build confidence using AI while keeping human judgment and client focus front and center. They were described alongside the September 10, 2026 announcement in which T. Rowe Price, a global investment management firm, and Anthropic said that Claude was expanding across the firm's investment organization.